# Choosing a credential for Get Plugin

Get Plugin (`GET /v1/organizations/plugins/{plugin_id}`) is the Claude Plugins API call for reading one Plugin. Which key to use depends on whose Plugin is being read.

**First, can the organization use the API at all?** The Plugins API serves Claude Enterprise organizations exclusively. For a Claude Platform (Claude Console) organization, or one with HIPAA readiness enabled, it is unavailable, so no choice of key helps.

**Reading a Plugin in the organization where the key was created.** Any accepted credential fits:

- an Admin API key scoped `read:plugins`
- an Admin API key scoped `read:org_audit`
- a Compliance Access Key scoped `read:compliance_org_data`, provided the Compliance API is enabled at the time; the scope is not accepted otherwise

**Reading a Plugin in a child organization.** Here the choice narrows. A parent organization can have linked child organizations, and the optional query parameter `organization_id` redirects the read to one of them. That redirection requires two things of the key: its scope is `read:org_audit` or `read:compliance_org_data`, and it was created for all of the parent's linked organizations. The child is named by its UUID or by its ID with the `org_` prefix.

**What a `read:plugins` key cannot do.** It falls outside that group, as does any audit or compliance key not created for all linked organizations. Such keys may put only their own organization's ID in `organization_id`. Naming a different organization produces a 404, so an administrator who needs Plugin details from several child organizations should not build on a `read:plugins` key.